Feeds, Stories and Reels are the placements for which one AI agent skill plans Meta creative variants and runs QA (quality assurance) on them. Its approach makes no assumption that a single crop or format works everywhere. That skill is found in the Claude marketplace plugin Meta Ads Skills - Automations.app, made by Automations.app, and is named meta-ads-creative-placement-qa.